**My first async tools session failed with "does not support async tools"**

*Hi, I'm new to Claude Managed Agents (the beta). I added `async_tools` to my create-session request and got a 400 that says something "does not support async tools." Did I format the request wrong?*

That message is about a model and not about formatting. It arrives with status 400 and the error code `async_tools_unsupported`, and its text names the model that lacks async tools support. Read the full message to find which one it is.

You have two ways forward. If you need async tools, switch to a model that supports them. If you can do without them, drop `async_tools` from the request. That field is `asyncTools` in the Java and PHP SDKs and `AsyncTools` in the C# and Go SDKs.